# Session threads and their events in the Anthropic Go SDK

Threads are nested under sessions in the beta part of the Anthropic Go SDK (anthropic-sdk-go). A thread is represented by `anthropic.BetaManagedAgentsSessionThread`, and two services work with it: `client.Beta.Sessions.Threads` for the thread itself, and `client.Beta.Sessions.Threads.Events` for its events.

The thread service is small. `List` takes a session ID and a `BetaSessionThreadListParams`, sends GET /v1/sessions/{session_id}/threads, and gives back a `*pagination.PageCursor` of threads. `Get` takes a thread ID and a `BetaSessionThreadGetParams` and reads GET /v1/sessions/{session_id}/threads/{thread_id}. `Archive` takes a thread ID and a `BetaSessionThreadArchiveParams` and sends POST /v1/sessions/{session_id}/threads/{thread_id}/archive. Both `Get` and `Archive` return `*anthropic.BetaManagedAgentsSessionThread`. The service offers nothing named `New`, `Update` or `Delete`.

A thread's events can be read in two ways, as a page or as a stream, and both methods take the thread ID:

```go
// listParams is an anthropic.BetaSessionThreadEventListParams
page, err := client.Beta.Sessions.Threads.Events.List(ctx, threadID, listParams)

// streamParams is an anthropic.BetaSessionThreadEventStreamParams
stream := client.Beta.Sessions.Threads.Events.StreamEvents(ctx, threadID, streamParams)
```

The first call sends GET /v1/sessions/{session_id}/threads/{thread_id}/events. Its result is a `*pagination.PageCursor[anthropic.BetaManagedAgentsSessionEventUnion]`, paired with an error.

The second call differs in three respects. Its path is GET /v1/sessions/{session_id}/threads/{thread_id}/stream, which has no `/events` segment before `/stream`. Its element type is `anthropic.BetaManagedAgentsStreamSessionThreadEventsUnion`, wrapped in `*ssestream.Stream`. It also returns exactly one value, so the assignment has no `err` on the left.